# An Annotated MCPB Manifest

Every MCPB bundle (a local MCP server packaged with its runtime) includes a `manifest.json`. The build-mcpb skill in Anthropic's mcp-server-dev plugin gives this example:

```json
{
  "$schema": "https://raw.githubusercontent.com/anthropics/mcpb/main/schemas/mcpb-manifest-v0.4.schema.json",
  "manifest_version": "0.4",
  "name": "local-files",
  "version": "0.1.0",
  "description": "Read, search, and watch files on the local filesystem.",
  "author": { "name": "Your Name" },
  "server": {
    "type": "node",
    "entry_point": "server/index.js",
    "mcp_config": {
      "command": "node",
      "args": ["${__dirname}/server/index.js"],
      "env": {
        "ROOT_DIR": "${user_config.rootDir}"
      }
    }
  },
  "user_config": {
    "rootDir": {
      "type": "directory",
      "title": "Root directory",
      "description": "Directory to expose. Defaults to ~/Documents.",
      "default": "${HOME}/Documents",
      "required": true
    }
  },
  "compatibility": {
    "claude_desktop": ">=1.0.0",
    "platforms": ["darwin", "win32", "linux"]
  }
}
```

**Header.** The example is written to manifest version `0.4` and points `$schema` at the matching v0.4 schema file. The fields `name`, `version`, `description` and `author` identify the server.

**`server.type`.** The permitted values are `node`, `python` and `binary`. The value is informational, because the real launch comes from `mcp_config`.

**`server.mcp_config`.** This object is the literal `command`, `args` and `env` to spawn. `${__dirname}` builds paths relative to the bundle, and `${user_config.<key>}` substitutes a setting chosen at install time. No prefix is added automatically, so the server reads exactly the variable names written under `env`, which here means `ROOT_DIR`.

**`user_config`.** Entries in this block are install-time settings that the host shows in its UI. A `type` of `"directory"` renders a native folder picker. The example does not use it, but `sensitive: true` stores a value in the OS keychain. The skill's `references/manifest-schema.md` lists all the fields.

**`compatibility`.** The last block states a Claude Desktop version range and a list of platforms. In the example these are version 1.0.0 or later, on `darwin`, `win32` and `linux`.